**Q: Our team hasn't hooked up any integrations. I figure write-spec will make me connect a tracker first, yes?**

No. When tools are not connected, the write-spec skill in Anthropic's product-management plugin (anthropics/knowledge-work-plugins) tells Claude to work entirely from what you provide and not to ask you to connect anything. The skill refers to three placeholder connectors and uses each only if it is connected:

- `~~project tracker`: related tickets, epics or features, existing requirements or acceptance criteria, and dependencies on other work items.
- `~~knowledge base`: research documents, prior specs, design docs, user research findings, meeting notes and decision records.
- `~~design`: mockups, wireframes, design explorations and relevant design system components.